**A Code Review finding has a line number but no inline comment. Is it shown anywhere next to the code?**

Yes, in the **Files changed** tab of the GitHub pull request. When Claude Code's Code Review produces a finding that is tied to a line but wasn't posted as an inline review comment, that finding appears in **Files changed** as an annotation on the lines it concerns. Look there when the **Claude Code Review** check run's title says issues were found but the diff shows no inline comments.

To see findings as a list with file, line, and summary, open the **Checks** tab and select **Claude Code Review** to view its severity table.